Marta is the only privacy lawyer at a furniture retailer, and her week is split among very different jobs: sorting new uses of personal data, writing assessments, reading vendor contracts and answering customers who ask about their data. She wonders whether one tool for Claude covers that spread.

The Privacy Legal plugin, listed on the Claude marketplace at claude.com/marketplace/plugins/privacy-legal, is described as doing five things. It triages processing activities. It generates Privacy Impact Assessments (PIAs). It reviews Data Processing Agreements (DPAs), whether the user is the controller or the processor. It drafts responses to Data Subject Access Requests (DSARs) within statutory timelines. It also monitors policy drift against practice, meaning the gap between what a policy says and what is actually done. The listing page has an "Add to Claude" link, which Marta can follow to add the plugin.